**Treating `pause_turn` as a failure**

*Our error handler flags any unexpected stop reason and reruns the prompt from scratch. Heavy Skill jobs keep hitting `pause_turn` and starting over. Is the job crashing?*

It is paused, and it can be resumed. Agent Skills might perform operations that need more than one request, and a `pause_turn` stop reason in a Claude Messages API response means the API paused a long-running Skill operation.

To let Claude continue its turn, pass the response back as-is in a subsequent request, as the assistant message in `messages`. Send the response's container ID with it, inside the same `container` object that lists your Skills. Leaving out the ID makes the request run in a new container, and the files created earlier in the turn are lost.